**Q: Just checking my understanding of Threads in the Claude Messages API: I can't continue from the same response twice?**

That's correct. A request continues a Thread by naming an earlier response in `previous_message_id`, and each response can be continued only once. If the response you name has already been continued, the Claude Messages API rejects the request with HTTP status 400 and the error code `thread_already_continued`. To recover, take the `id` of the Thread's most recent response and continue from that one instead. In practice, your code should update the `id` it keeps after every turn, so the next request never points at a response that was already used.